# Code review: a scripted MCP Inspector load test

The script under review runs an MCP Inspector CLI load test and reads the 99th-percentile latency with `jq`:

```bash
mcp-inspector --cli <server> --method tools/call --tool-name search \
  --tool-arg query=mcp --load --load-rate 50 --load-warmup 5 \
  --load-duration 30 --quiet | jq '.result.latencyMs.p99'
```

**The path does not match the output.** With no `--format` and stdout going to a pipe or file, the Inspector prints the bare summary as pretty-printed JSON, a behavior kept so that scripts written against earlier releases still work. The `{ "result": … }` wrapper comes with `--format json`. Add that flag.

**`--quiet` hides a needed warning.** Under `--load-rate`, a server that is too slow for the target can post healthy latency while most of the planned load never ran. The Inspector warns on stderr when fewer than 90% of `plannedStarts` were started, and `--quiet` drops the warning. If it fires, raise `--load-concurrency`, lower the rate, or move to open loop.

**One number is too little.** The summary also has `tool`, `concurrency`, `durationMs`, `requests`, `ok`, `toolErrors`, `errors`, `errorRate`, `elapsedMs`, `throughput`, `okThroughput`, `errorLatencyMs`, `errorMessages` and `toolErrorMessages`. Each latency object offers `min`, `mean`, `p50`, `p90`, `p95`, `p99`, `p999` and `max`.

**The warm-up is fine, with two cautions.** Its five seconds use the same connections and are excluded from every figure, and `--load-duration 30` bounds just the measured part. If the warm-up stops early, nothing is measured. Should this script later adopt `--load-steps` or `--load-ramp`, remove `--load-warmup`, since it is refused with both.

```bash
mcp-inspector --cli <server> --method tools/call --tool-name search \
  --tool-arg query=mcp --load --load-rate 50 --load-warmup 5 \
  --load-duration 30 --format json \
  | jq '.result | {errorRate, okThroughput, droppedSlots, p99: .latencyMs.p99}'
```